**Weekly report idea: group by the `team` tag on projects and the `cost_code` tag on chats. Will seven days fit in one request?**

It won't, because the cap is 3 days. On the Claude usage and cost endpoints (beta, header `analytics-usage-cost-2026-08-24`), pairing a chat and session tag with any other tag, project tags included, puts the request under the limits for grouping with another dimension:

```
group_by[]=tags.claude_apps[cost_code]&group_by[]=tags.claude_project[team]
```

Those limits also don't support `1h` or `1m` for `time_bucket_width`, and a request that breaks a limit returns a `400` error. Split the week into ranges of 3 days or less. Both kinds of tag count toward the five-tag limit in `group_by`, so this request uses two of the five. Neither kind counts toward the limit of five dimensions.